# Design note: how organization settings reach Claude Code cloud sessions

An administrator planning for Claude Code cloud sessions has three possible channels for configuration, and they behave differently.

**Server-managed settings.** These are the organization's settings held on Anthropic's servers. A cloud session fetches them when it starts, and they apply in the session. Two cases are excluded: Claude Tag sessions, and sessions on a self-hosted runner that uses Amazon Bedrock or Google Cloud's Agent Platform.

**Device-deployed settings.** Settings pushed to a person's device through MDM, or placed there as managed settings files, don't reach the cloud environment. Self-hosted environments, where sessions run on the organization's own runners, have an additional source: sessions there also read the managed settings file in the runner image.

**Repository settings.** A committed `.claude/settings.json` travels with the clone, yet parts of it are left out in an Anthropic-hosted environment:

- `allow` rules and `additionalDirectories` require workspace trust, and the session starts without it.
- Plugin marketplaces listed under `extraKnownMarketplaces` are not added by the session.

**Consequences for the design.** A policy that exists only in an MDM profile governs laptops and not cloud sessions, so the organization-level channel to plan around is server-managed settings, with the two exceptions above. A repository that depends on its `allow` rules, extra directories or declared marketplaces will not have them in Anthropic-hosted sessions. For self-hosted runners, the managed settings file in the runner image is a further place that sessions read.